Mei is moving her small game studio's Claude Code setup from one provider to another. She asks whether she must add a setting so that a streamed answer that stalls still gets cut off.

For the event-level streaming idle watchdog, she has nothing to add. This Claude Code timer closes a stalled streaming connection, and it is on by default for all providers whenever `CLAUDE_ENABLE_STREAM_WATCHDOG` is unset. The variable exists for overriding the default: `0` force-disables the watchdog and `1` force-enables it.

To keep the watchdog but let it wait longer, Mei sets the timeout in milliseconds with `CLAUDE_STREAM_IDLE_TIMEOUT_MS`. In Windows PowerShell:

```powershell
$env:CLAUDE_STREAM_IDLE_TIMEOUT_MS = "900000"
claude
```

Other stall timers run alongside this one, so `CLAUDE_ENABLE_STREAM_WATCHDOG=0` switches off the event-level watchdog specifically and is not a control for all of them.